**Q: Is AirOps purely self-serve software? I assumed there were no people involved once you sign up.**

That assumption doesn't match how AirOps describes it. According to AirOps, its platform and agents are powered by Claude and also supported by AirOps' team of experts, so human support is part of the offering. AirOps says this combination helps marketers do three things: analyze how their brand is performing, execute strategy across key channels, and stay ahead of the competition. These are the company's own claims, made in the Claude Marketplace listing for the AirOps AI Marketing Platform.